After a network hiccup, Amara reran her setup script for a retail chain's Claude Enterprise tenant. She assumed that a second request for a group called "Store Managers" would be turned away as a repeat, and she planned to use that rejection as her safety net.

That net doesn't exist. Her script calls Create RBAC Group in the Claude API (`POST /v1/organizations/rbac_groups`, beta, Claude Enterprise organizations only; RBAC means role-based access control). The `name` parameter of this endpoint is not uniqueness-enforced, so the API does not stop two groups from sharing a name. Sending `{"name": "Store Managers"}` twice can leave her with two groups labeled alike.

If Amara wants one group per name, her own code has to guarantee it. For example, the script can record the `id` returned for each group that it creates and skip names already in that record.